Before his agency's designers add a motion graphics plugin to Claude, an operations lead named Teo wants the complete list of tools it exposes, so he can record it in the team's notes.

For Stewdio, the Claude marketplace listing shows 18 tools:

```
capture
create_assets
create_comment
create_file
delete_asset
delete_file
edit_xml
list_assets
list_comment_threads
list_files
open_stewdio
read_documentation
read_xml
rename_asset
rename_file
resolve_comment_thread
send_feedback
write_xml
```

Stewdio is the plugin for creating motion graphics, brand assets and animations by describing them to Claude and refining them in a visual editor. Teo should treat his record as a snapshot. The listing notes that Anthropic does not control which tools developers make available and cannot verify that they will work as intended or that they won't change.